The ic-memo skill in Anthropic's anthropics/financial-services repository, which drafts investment committee memos for private equity deals, lays out its workflow in three steps. Step 1 is "Gather Inputs". Step 2 is "Draft Memo Structure". Step 3 is "Output Format". The inputs are therefore gathered first, the memo structure is drafted second, and the format of the output is set last.